# Design note: what a retry preserves in a self-hosted Claude Managed Agents upgrade

Recovery from a failed upgrade of self-hosted Claude Managed Agents ends in a retry: you read the logs, correct the cause, and start the new release once more. The database and the configuration files respond to retries differently, so they need different care.

## The database

The migration is the schema change that runs ahead of server startup, and repeating it is safe. It can also be refused. The log line `servers of another release are still running` marks a refused migration, which leaves the database as it was. To proceed, repeat the upgrade from the step that stops running work and verify that all servers stop. Allow 20 seconds for any server that had an unclean shutdown, because it is counted as running until then.

## The configuration files on Docker Compose

The commands that prepare the new release replace the new `.env` and `compose.config.yaml` every time they run. Edits made to those files are lost on a rerun unless you save them first. Retry in the terminal that you used originally. When the failing command was `tar`, fix the cause and rerun the whole set of commands.

## A failure with no message

`compose.config.yaml` is your settings file. If the new Compose directory doesn't receive it, the server starts with default settings and doesn't warn you. This matters when `keep-names.sh`, the script that records database and volume names in `.env`, failed or didn't run the first time. When you rerun the script to record the names, also copy the settings file from the old Compose directory, using the new directory's full path:

```bash
cp compose.config.yaml "<new-directory>/"
```

Afterward, redo your edits for the new release in that file.